**Annotated response: reading a Claude API spend-cap error field by field**

This is the body that accompanies HTTP 429 after an organization has spent its usage tier's monthly cap on the Claude API:

```json
{
  "type": "error",
  "error": {
    "type": "rate_limit_error",
    "message": "You have reached your API usage limits: your organization has crossed its monthly API usage threshold, set based on your organization's API tier. You will regain access on 2026-09-01 at 00:00 UTC.",
    "details": { "error_code": "enforced_spend_limit_reached" }
  },
  "request_id": "req_018EeWyXxfu5pfWkrYcMdjWG"
}
```

**`error.type`** reads `rate_limit_error`. An ordinary rate limit, the kind caused by too many requests in a period, reports the same value, so this field cannot say which of the two situations occurred.

**`error.details.error_code`** settles the question on the Messages API. The value `enforced_spend_limit_reached` identifies the monthly spend cap, and it is the field that code should branch on.

**`error.message`** explains that the organization crossed a monthly threshold set by its API tier. That threshold is the most an organization can spend on the API in one calendar month: $500 USD on Start, $1,000 USD on Build and $200,000 USD on Scale. The message also gives the moment access returns. In this sample it is 00:00 UTC on September 1, 2026, which follows the general rule that usage stays paused until 00:00 UTC on the first day of the next month.

**`request_id`** sits at the top level, beside `type` and `error`, and begins with `req_`.

The date in the message can be beaten. An organization that requests a higher limit can resume earlier, because moving to a higher tier restores access.